**Worked example: writing a service catalog entry for Claude Managed Agents**

Priya maintains her engineering group's catalog of external services, and a team has just started using Claude Managed Agents. In that product, an agent is a reusable, versioned definition of persona and capabilities, and a session references the agent by ID to run tasks. She fills in four standard rows.

**Row 1: where it runs.** She lists four platforms: the Claude API, Amazon Bedrock, Claude Platform on AWS, and Claude Models on Google Cloud (Anthropic managed). Each one supports agent configurations with Beta status and for all models. She adds a footnote that some agent behavior differs on Amazon Bedrock.

**Row 2: zero data retention (ZDR).** The entry is "Not eligible", with a single exception written beside it: self-hosted Managed Agents under Legacy ZDR.

**Row 3: HIPAA.** This entry is also "Not eligible". Priya leaves the exception column empty, because the ineligibility covers every sub-feature of Managed Agents.

**Row 4: endpoints in scope.** The terms in rows 2 and 3 apply to three paths, so she names them all.

| Row | Catalog value |
| --- | --- |
| Platforms (Beta, all models) | Claude API; Amazon Bedrock; Claude Platform on AWS; Claude Models on Google Cloud (Anthropic managed) |
| ZDR | Not eligible, except self-hosted Managed Agents under Legacy ZDR |
| HIPAA | Not eligible, all sub-features |
| Endpoints | `/v1/agents`, `/v1/sessions`, `/v1/environments` |

A colleague asks whether `/v1/agents` could be dropped from the last row, since it deals with configuration rather than running work. She keeps it. The agents endpoint is one of the three that the data handling terms cover, together with the sessions and environments endpoints.